The value `transcript_page_read_limit_exceeded` turns up in `error.details.error_code` on one particular Claude Compliance API response: an HTTP 400 of type `invalid_request_error` reporting that a page of a session's transcript is too large to read. Sending the identical request again does not help.

```json
{
  "error": {
    "type": "invalid_request_error",
    "message": "This page of the session's transcript is too large to read, and retrying will not help. If you are reading newest first (order=desc), read this session oldest first instead: omit the order and page parameters, then follow next_page.",
    "details": {
      "error_code": "transcript_page_read_limit_exceeded"
    }
  }
}
```